One builder method in a C# camping-gear rental bot returns a list of content blocks that gets used for every kind of message, instructions included. With `Anthropic` package v13 (Claude API version `2026-10-21`), the list still serves customer turns but no longer converts for the system message.

System messages now have separate content classes. `SystemMessageParamContent` holds a string or a list of `TextBlockParam`, and `BetaSystemMessageParamContent` holds a string or a list of `SystemMessageContentBlock`. Neither a `List<ContentBlockParam>` nor a `List<BetaContentBlockParam>` converts to them, so the instructions need their own list or a plain string.

The general content classes were renamed too: `MessageParamContent` is now `MessageContentParam`, and `BetaMessageParamContent` is now `BetaMessageContentParam`. Beta code that reads messages also needs a null check, since `Content` is optional on `BetaSystemMessageParam` and `BetaMessageParam.Content` can therefore be `null`.